A logistics company runs a shipment-tracking assistant on Claude Platform on AWS, the Anthropic-operated offering reached through an AWS account. Its operations lead wants one AWS-side record of activity and notices that some things teammates did in the Claude Console never appear in it.

AWS CloudTrail is the right tool for that record, and the gap comes from how requests travel. CloudTrail can capture every request that passes through the AWS gateway. Some Claude Console pages send their requests straight to Anthropic, and CloudTrail can't capture those.

To know which Console activity to expect, the lead checks the list of available Console pages for Claude Platform on AWS and reads the **Through AWS gateway** column. Requests from pages marked **No** bypass the gateway, so their absence from CloudTrail doesn't indicate a logging misconfiguration.